A project may begin by sending `search_result` blocks (retrieved text for Claude, with a source and title) through the Messages API and later add Managed Agents. Staying on one platform through that change requires search results support in both APIs. Three platforms have it, for all models: the Claude API, Claude Platform on AWS and Claude Models on Google Cloud (Anthropic managed). In Managed Agents, the blocks go only in tool results.